The Mixpanel connector for Claude provides 20 tools for working with Mixpanel data. Together they cover projects, events, properties, tags, issues, the Lexicon URL, queries, reports, dashboards and user replays data. The list in its Claude marketplace entry begins with Get-Projects and ends with Get-User-Replays-Data.